A research assistant building a plain-text collection of state rules is puzzled. Maine's manual will not go through her PDF converter, and on Ohio's site she cannot find anything to download.

Both cases are covered in REFERENCE-DATA.md, part of the fraud-detection skill in Anthropic's `anthropics/healthcare` repository. Maine, Arkansas and Missouri (ME, AR, MO) publish Medicaid policy as DOCX files, not PDFs. She fetches them with `curl` and then converts them with `pandoc` or with this:

```
libreoffice --convert-to txt
```

Ohio belongs to another group. OH, MD, OR, OK, MT and RI have HTML-only rule chapters, and no PDFs exist there. For those states the instruction is to save the rendered page text instead of looking for a PDF. The `siteArchitecture` field in each `state-policy/<st>.json` config tells her what to expect from a site.